The `/matter-intake` skill, part of the litigation-legal plugin in Anthropic's GitHub repository anthropics/claude-for-legal, puts every new legal matter through one uniform set of ten intake steps. Identification comes first and the conflicts check second. Steps 3 to 10 then follow in this order: source (how the matter arrived), risk triage, materiality, outside counsel, internal owners, legal hold, key dates and initial posture. The skill is meant to be used when a user says "new matter" or "intake this matter", or wants to bring a matter into the portfolio.